**Q: I'm new to vector search. After the Claude cookbook's summary database finds a match, do I need a separate lookup to get the actual text back?**

No extra lookup is needed. The Python class `SummaryIndexedVectorDB` in the Claude Cookbook retrieval augmented generation (RAG) guide, published July 2, 2024, keeps every whole chunk item as metadata, meaning the data stored alongside the embeddings. `load_data` does this with `self.metadata = data`, where `data` is the list of chunks read from the JSON file. Each search result then carries the chunk's heading, text and summary under its `metadata` key:

```python
results = db.search(query, k=3)
for result in results:
    chunk = result["metadata"]
    print(chunk["chunk_heading"], chunk["text"], chunk["summary"])
```

In this example, `db` is a loaded `SummaryIndexedVectorDB`.